**Why a raw HTTP call and the C# SDK can return different Files or Skills shapes**

A raw HTTP request that includes the `files-api-2025-04-14` or `skills-2025-10-02` header continues to get the older beta response shapes. The Anthropic C# SDK quit attaching those headers in release 12.44.0, dated 2026-08-27, so its beta services began matching their non-beta counterparts:

```text
client.Beta.Files   -> same shapes as client.Files
client.Beta.Skills  -> same shapes as client.Skills
```

C# code that calls the beta services finds the matching model types in `Anthropic.Models.Beta`, each named with a `Beta` prefix.